**`mcp_servers` in a message batch: allowed, same price, one failure case**

`mcp_servers` names the remote Model Context Protocol (MCP) servers for Claude's beta MCP connector, and Message Batches API requests accept it. MCP tool calls made through a batch are priced the same as those in regular Messages API requests. One organization setting changes the outcome: if an admin has turned off **Allow access to the MCP connector**, every request in the batch that includes `mcp_servers` receives an `errored` result.